# Pairing session: tracing a subagent's spreadsheet through the Compliance API

Two engineers at a Claude Enterprise organization are reading a Get chat messages response for a claude.ai chat that continued in a session in the cloud.

**Ines:** Claude handed part of this task to a subagent, and I see the handoff and the result. Is the spreadsheet it built reachable?

**Tomas:** Yes. The chat includes the delegation, its result, and any files and artifacts that the subagent creates or sends. You can't browse for it, though. The Compliance API downloads files and artifacts by ID, and you collect those IDs from each message's `files`, `generated_files` and `artifacts` arrays. Project-level uploads come from the project attachments endpoint. Only the artifacts under List code artifacts, like Claude Docs documents, have a listing of their own.

**Ines:** It's in `generated_files`. Which call?

**Tomas:** Download a Claude-generated file for the content, Get generated-file metadata for the details. Both accept any ID from that array. The origin of the ID decides. From `files` or a `project_file` attachment, it would be Download file content or Get file metadata. A `version_id` from `artifacts` goes to Download artifact content or Get artifact metadata, and a `project_doc` ID goes to Get project document content for plain text or Get project document metadata.

**Ines:** And the connector calls that fed the spreadsheet?

**Tomas:** A subagent's other tool calls, connector and web calls included, are in the remote session transcript. They carry no mark saying a subagent made them. If the subagent ran a skill or another subagent, the calls inside that are not always returned.